A bakery chain's ordering agent was tuned for an earlier Claude model, and its new maintainer assumes that old tweaks are harmless on Claude Fable 5.2. Anthropic's testing found otherwise: some instructions and interventions designed for earlier models raised cost, caused side effects, or no longer had an effect.

Migrating to Claude Fable 5.2 calls for a review of the prompts and of the harness, meaning the code around the model. Seven practices need reconsidering:

1. Standing instructions to delegate to subagents.
2. A token budget shown to the model in the prompt.
3. Harness code that edits earlier turns.
4. The "treat that answer as done" lines offered for Claude Opus 5.5.
5. Instructions to think less.
6. Style rules for writing.
7. Rules, notes, and memories that have built up.

Changes to the system prompt or tools should go into new conversations only.